**Turning off personal environments: effect on new and running work**

Turning off personal environments in Claude Code blocks new work from starting in any Anthropic-hosted environment that belongs to one person. The block covers new cloud sessions, runs of cloud scheduled tasks, and project threads, and an Owner's own personal environment is included. A session that is already running in a personal environment continues until it becomes idle. From then on it can't run commands or reach its files, so the Owner of the Team or Enterprise organization should ask everyone to push their work beforehand.